A junior associate wants help with matter budgets and is unsure how precisely she has to word her search. With the registry-browser skill of the Legal Builder Hub plugin, in Anthropic's claude-for-legal repository, the query is matched against skill names and descriptions, and simple keyword matching is considered sufficient. The skill gives its reason: the registries "are small enough that fuzzy search is overkill." Fuzzy search means approximate matching that tolerates near misses.

Her best approach is to use a word likely to appear in a skill's name or description. If no good keyword comes to mind, the skill also supports browsing by category, provided the registry organizes its skills that way.